**Run trace: following four web calls through `allowed_hosts` in Claude Managed Agents**

An agent summarizes a software vendor's documentation. Its environment, the container template that the session runs on, uses the deny-by-default `limited` policy:

```json
{
  "networking": {
    "type": "limited",
    "allow_package_managers": true,
    "allow_mcp_servers": true,
    "allowed_hosts": ["*.example.com"]
  }
}
```

The `web_search` and `web_fetch` tools run on Anthropic's servers, yet under `limited` networking they are still held to `allowed_hosts`. Here is what each call produces.

**Call 1: `web_fetch` on `docs.example.com`.** The wildcard matches every subdomain of `example.com`, so the host list lets this call through.

**Call 2: `web_fetch` on `example.com`.** The agent gets an error result in place of the page. `*.example.com` excludes the bare domain, which needs its own entry. The reverse also holds: an entry of `example.com` matches that exact host only and would miss `www.example.com`.

**Call 3: `web_fetch` on a PyPI project page.** This is another error result. `allow_package_managers` opens registries such as PyPI and npm, and `allow_mcp_servers` opens the agent's configured MCP server endpoints (both default to `false`), but neither flag contributes a host to the web tools.

**Call 4: `web_search` for the vendor's product name.** Hits on subdomains of `example.com` come back. Results from unmatched hosts are omitted from what the agent sees.

Two variations change the whole trace. With no hosts listed in `allowed_hosts`, all four calls come back without a page or a search result, even with both flags set to `true`. On an `unrestricted` environment or a self-hosted one, the environment places no limit on these two tools, so none of this host matching occurs.